Anthropic's reach in a Claude Managed Agents self-hosted sandbox has four stated limits. It cannot fast-revoke a leaked environment key (`ANTHROPIC_ENVIRONMENT_KEY`, the credential for an environment's work queue). It cannot verify your container image or supply chain. It cannot sandbox tool execution inside your container. And once tool output has reached your infrastructure, it cannot enforce retention on that output. In this mode the agent loop stays on Anthropic's orchestration layer while bash, file operations and code run on systems you control.